Consider an app that starts a conversation on `claude-fable-5-2` and hands later turns to another model. As of November 9, 2026, the API removed part of that history without raising an error, because no other model could read it. The same happened for conversations begun on `claude-mythos-5-2`. The content that was dropped was the thinking blocks of Claude Fable 5.2 and Claude Mythos 5.2.